**Smoke test broke after publishing**

*App went live. I tried linking with my own Claude account as a check and had no organization to choose. Did publishing break something?*

If your only organization is the one that owns the app, this is expected. Once a Claude Platform OAuth app (beta) is live, the linked billing approval page has nothing to offer such a person, and clicking the button back to the app delivers `error=access_denied` with your `state` value. Customers can hit the same empty page for other reasons, including these two: they don't have the Admin or Billing role in any Claude organization, or their only organizations are of a kind that can't link.